**Q: I assumed MCP was a flat community where every participant has the same say. Is there actually a chain of roles?**

There is a hierarchy. SEP-932, the governance proposal for the Model Context Protocol (MCP) project created on 2025-07-08, defined four levels: Contributors → Maintainers → Core Maintainers → Lead Maintainers. Contributors sit at the entry level and Lead Maintainers at the top.

The proposal explained that this model was chosen because it was effectively how project decisions were already being made at the time. It did not present the structure as permanent, and said governance would continue to evolve in the best interest of the project. Because SEP-932 (SEP stands for Specification Enhancement Proposal) is a Final, historical record, it does not show any later changes.